An AI tool has flagged a function in a vendor's product because it looks like code that is often unsafe. The analyst reviewing it cannot yet say whether it is a true weakness or just a resemblance, and she wants to know what would convince the vendor.

According to Anthropic's article "Preparing your security program for AI-accelerated offense", the answer is to walk through the code path. The report should show three points: where the input enters, where it is mishandled, and where the consequence occurs. Anthropic says this is the part that distinguishes a real finding from a pattern match. The analyst therefore follows the data from its entry point to the place it is handled wrongly and on to the resulting harm, and lays out those three steps in her report.